**Q: I'm blocking out most of an hour for `build-agent`, since surely Claude needs every detail answered before it drafts a skill. Sound right?**

It should take far fewer questions than that. The `build-agent` skill in Anthropic's Small Business plugin tells Claude to ask three to five questions at most before showing a draft. Its capture guide reasons that an owner who wanted to save two hours a week will not spend forty minutes specifying a skill. It also holds that a wrong draft is easier to correct than a blank page, and that the correction produces better information than another question would have. The suggested wording for moving on is:

```
That's enough to build a first version. Let me draft it and you tell me what's
wrong — faster than me guessing at more questions.
```